A furniture maker plans to forward her quarterly numbers to her bank. One of her connected payment accounts returned no data during the run, and she would rather see a gap than a figure she can't defend.

The report-builder skill in Anthropic's Small Business plugin has a firm rule for this: Claude does not invent a number. When a source returns nothing, the report shows "n/a" and names that source, so the owner knows which connection came back empty. On the default HTML report page, these "n/a" sources are listed in one quiet footer line.

The skill states its reason plainly: "A plausible-looking guess in a report the owner forwards to their bank is a serious failure." An empty source also doesn't block the rest of the report; it is recorded and the run continues.